**Reco connector: identity, app and asset tools**

The Reco connector in the Claude marketplace connects Claude to a Reco tenant through Reco's MCP (Model Context Protocol) server. Thirteen of the 24 tools in its listing deal with identities, apps and assets, and all thirteen names begin with `list_`:

```
list_identities
list_accounts
list_groups
list_apps
list_app_instances
list_apps_comments
list_saas_to_saas
list_ai_agents
list_integrations
list_devices
list_files
list_ip_addresses
list_external_business_units
```